A developer at a subscription meal-kit company assumed she would have to build a small proxy that stamps the billing key onto every request Claude makes from the support channel in Slack.

Claude Tag already does that job through Bundle credentials. A Claude Tag Bundle can hold credentials for outside services, and the Claude Tag API (beta, Claude Enterprise organizations only) adds them. Suppose a Bundle attached to the support channel has a credential for `billing.example.com`. The flow has two parts. Claude runs a command such as `curl` to call that host over HTTPS. Claude Tag then allows the request and adds either the secret itself or an access token that it gets with the secret.

Her work is to add a credential that names the billing host and to attach the Bundle to the channel where Claude should use it.